**Auditing an issuer entry for Google or GitHub Actions**

Because other organizations get tokens from the same issuer, an entry for Google or GitHub Actions on a self-hosted Claude Managed Agents server deserves three checks. Is each permitted `groups_claim` value written in quotes as a `group`, free of the wildcards `*` and `?`? Has every other mapping, such as `"eng-*"`, been removed? Is `default_role` absent? These checks matter because nothing but the `roles` entries stands between outsiders and the server.